The guideline-generation skill in Tribe AI's Brand Voice plugin for Claude Cowork verifies guidelines through the quality-assurance agent (`agents/quality-assurance.md`) before presenting them. All major sections must be populated, including Brand Personality and Content Examples if sources support them. There must be at least 3 voice attributes with evidence, 4+ rows in the "We Are / We Are Not" table, and at least 3 contexts in the tone matrix. The check also requires confidence scores per section, source attribution for all extracted elements, no exposed PII, and recommendations on open questions.